Calling a Zoom REST endpoint with an access token means prefixing the path with `https://api.zoom.us/v2` and sending the token after the word `Bearer` in the `Authorization` header. The Python example in the partner-built Zoom plugin's authentication-flows guide does it this way:

```python
response = requests.request(
    method,
    f'https://api.zoom.us/v2{path}',
    headers={'Authorization': f'Bearer {token}'},
    json=json_data
)
```

This code belongs to the `request` method of the `ZoomS2SAuth` class. Its Node.js counterpart uses the same base URL and header, and the Node.js usage example reads `ZOOM_ACCOUNT_ID`, `ZOOM_CLIENT_ID` and `ZOOM_CLIENT_SECRET` from the environment.